**Decision Guide: `/client-letter` or `/status client` in the Legal-Clinic Plugin**

Claude for Law School Clinics, the legal-clinic plugin in Anthropic's claude-for-legal GitHub repository, has two commands that replace its deprecated `plain-language-letters` skill. The choice between them depends on what the message to the client has to do.

**Is the message routine correspondence?** Use `/client-letter [type]`, which runs the skill in `skills/client-letter/`. Routine messages include these:

- confirming an appointment
- requesting documents
- sending a brief "we filed it" update

**Is the message a substantive status update for the client?** Use `/status client`. This runs the skill in `skills/status/` in client-facing mode.

**What if the message is an update of some kind?** Both commands handle updates, so the word alone does not settle the choice. A brief note that something was filed counts as routine and belongs to `/client-letter`. A substantive update belongs to `/status client`.

**Does the choice affect how readable the text is?** The two commands draw on the same rules. Each applies the plain-language standards from CLAUDE.md, which cover reading level and the avoidance of jargon.

**Is the result ready to send?** The plugin's README describes every output as "a draft for student analysis and attorney review." Nothing leaves the clinic without going through the supervision model that the professor set at setup.